**Briefing: Joel Hron's plans for Claude at Thomson Reuters (July 2026)**

**Who:** Joel Hron is CTO of Thomson Reuters, a global content and technology company whose products include Westlaw and Practical Law for legal research and practical guidance, and CoCounsel Legal, its legal AI platform. Anthropic profiled his work in an article dated July 8, 2026, "Working at the frontier: How Thomson Reuters builds AI for high-stakes professional work."

**What his team wanted next:** According to the article, Hron and his team were eager to push the boundaries with Claude Fable 5 and future Claude models. Three areas were named:

- longer-horizon work;
- better context management;
- tool calling they can count on across the chain of tasks an agent runs.

**How he works with code:** The article described Hron as just as eager to use these models in his own work. He said that Claude Code had let him "be far more technical again." When he returns to a codebase that he hasn't touched in months, he gets up to speed within minutes rather than a day.

**How he tests ideas:** Hron also turns to Claude Cowork, which product, operations, and business teams at Thomson Reuters use for process automation and light prototyping. His own use, as the article reported it, is to take on the perspective of a CFO or strategy officer and pressure-test ideas.